To get a readable, clickable chart plus Claude's view of what stands out in a CSV, a prompt in the Claude app on web or desktop at claude.ai can combine several requests. It asks what the data is saying and where the strongest relationships are. It requests a correlation matrix in which any pair of variables can be clicked to see the scatter plot. It includes the words "flag anything that surprises you," asks Claude not to hold back on readability, and mentions that the result is being presented to a committee. Together these make up a model data-exploration prompt for Claude.